The day after a Primary Owner at an engineering consultancy tightened phone access, the help desk filled with tickets: nobody could reach the company's Claude organization from any phone app. He had chosen Block unmanaged apps under Mobile app restriction, expecting staff to carry on in some approved app.

That option blocks Claude for iOS and Claude for Android and leaves only Claude for Intune working. Claude for Intune is available for iOS on Enterprise plans, and it has to be set up first. His company had never done so, which left users with no mobile app at all. An Enterprise organization planning to use Block unmanaged apps should finish setting up Claude for Intune before selecting it. Claude on the web and Claude Desktop remain usable in the meantime.